**Record tools in the NetSuite listing for Claude**

`ns_createRecord`, `ns_getRecord`, `ns_updateRecord` and `ns_getRecordTypeMetadata` are the four record tools of the NetSuite listing in the Claude marketplace. Three of the names pair a verb with the word Record: create, get and update. The fourth refers to metadata about record types. These four are part of the 17 tools that the listing names for connecting Claude to NetSuite data.